**Adding and describing schema fields in the Anthropic Ruby SDK**

When a schema field has to be present, write it with `required`; when it may be left out, write it with `optional`. Both lines go inside a subclass of `Anthropic::BaseModel`, the Anthropic Ruby SDK's class for input schemas, and both follow the pattern of a symbol name followed by a type. To explain what a field means, such as telling the reader that a location is a city and state, pass the text through `doc:`.

```ruby
required :location, String, doc: "The city and state, e.g. San Francisco, CA"
required :age, Integer, doc: "Age in years"
optional :flexible_dates, Anthropic::Boolean
```